**Worked example: the late life of a Managed Agents agent**

Suppose a developer has used the Anthropic Python SDK to create a Claude Managed Agents agent, an environment `env`, a vault holding one end user's credential, and a session that ran a turn against GitHub. All calls below are under `client.beta`.

The developer first revises the prompt, passing the current version so that a concurrent edit causes a rejection:

```python
updated = client.beta.agents.update(
    agent.id,
    version=agent.version,
    system="You navigate GitHub repositories. Be terse.",
)
versions = client.beta.agents.versions.list(agent_id=agent.id)
print(updated.version, len(versions.data))
```

The update yields a new version of the agent, and `updated.version` shows which one. The second call lists the agent's history in `versions.data`. Earlier definitions are included, because every historical version can still be queried.

With the experiment finished, the developer follows the cleanup sequence of the Claude Cookbook's Managed Agents production tutorial (published April 8, 2026). It opens with `wait_for_idle_status`, a helper from the cookbook's own `utilities` module that waits for the session to be idle.

```python
wait_for_idle_status(client, session.id)
client.beta.sessions.archive(session.id)
client.beta.environments.archive(env.id)
client.beta.agents.archive(agent.id)
client.beta.vaults.credentials.archive(credential.id, vault_id=vault.id)
client.beta.vaults.archive(vault.id)
```

Sessions, environments and agents each offer an `archive` method that takes the resource ID. The tutorial's order runs session, environment, agent, credential, vault. The credential precedes the vault because a vault's credentials are not archived along with it.